Release 0.20.0 of self-hosted Claude Managed Agents treats three header and telemetry settings differently from 0.18.0. Names in `inference.headers` are read with underscores as hyphens, and a reserved or repeated name stops the server from starting. With trace export on, the server forwards a caller's `tracestate` header as well as `traceparent`. The `OTEL_LOGS_EXPORTER` variable, ignored by 0.18.0, now determines whether the server log is exported.